**Running a large Zoom webinar: four recommendations**

Keeping a large audience organized is the reason to favor Q&A over chat in a Zoom webinar. Better tracking and control come from pre-registering attendees, and a practice session lets the setup be verified before the event goes live. Attendee video should be disabled, though webinars already have it off by default. These four recommendations make up the "For Large Webinars" best practices in the Zoom plugin's Meeting SDK webinars reference, found in the anthropics/knowledge-work-plugins repository.